**Timing causes behind no-project-ID rows**

Rows with no project ID in a Usage and Cost Analytics API report grouped by project and project tag can reflect when usage happened. Two cases apply. Most usage from before reporting by project became available to your organization is placed there. So is some usage that had no project assigned at the moment it occurred, even though its session has a project. Such rows are expected in this beta feature (header `analytics-usage-cost-2026-08-24`).